Showing users a label such as "page 1" for a cited PDF passage requires reading two numbers from the Claude API response correctly. `start_page_number` counts from 1, while `end_page_number` is exclusive, so the last cited page is one below it; the pair 1 and 2 covers page 1 alone. Both fields belong to citations whose `type` is `page_location`, the format used for PDF documents. Such a citation also includes `document_index`, `document_title`, and `cited_text`, and that last field doesn't count toward output tokens.